**I'm writing a parser for responses from the claude.ai project tag endpoints. Is there a separate field for projects in the new projects experience, or what should I expect?**

Read `claude_project_id`. When a project is in the new projects experience, that field in the response holds the project's `chan_` ID. Make sure that any validation you write for the field accepts `chan_` IDs. Otherwise your parser will reject valid responses for these projects.

claude.ai has two kinds of project, classic projects and projects in the new projects experience, and this detail concerns the second kind. The project tag endpoints are a beta feature of Claude Platform, with the beta header `ce-project-tags-2026-10-09`.